**Briefing: what a plant should expect when data-consolidate cleans up identifiers**

*Background.* The data-consolidate skill, part of the Claude for Manufacturing plugin in anthropics/claude-plugins-official, joins a plant's systems into one dataset. Its reference file `join-keys.md`, which Claude is told to load before any join, assumes a plant runs five to eight systems acquired at different times by different departments. The same physical item therefore has a different identifier in each, and identifiers must be normalized, meaning reshaped to a common form, before they match. Two hard rules and one division of approval govern that work.

*Original identifiers survive.* Claude is instructed to compare on the normalized form but to store and display the original. Each system's own identifier stays verbatim next to the normalized key and is never overwritten, so staff can look up records in the vocabulary they already use.

*Every change is logged.* The data quality report names each normalization rule that fired, counts the records it touched, and shows a before-and-after example. The file's reasoning is that "A silent normalization is indistinguishable from a bug," and that when a total first looks wrong, the log is the only way to tell the two apart.

*Riskier steps are proposed separately.* Of the five ordered steps, or rungs, the first three cover whitespace, case and punctuation, and are safe to propose as automatic. Rung 4 (restoring leading zeros) and rung 5 (stripping a revision suffix) change meaning and always arrive as their own proposals, because either can be wrong. Rung 4 pairs `451` with `00451` only after a test shows that the zero-padded variant exists on the other side.